An integer passenger count is all a booking system asks for when it declares `passengers: int`, yet a non-strict Claude API tool might deliver the word `"two"` or the quoted digit `"2"`. To receive `passengers: 2` with the right type, the developer sets `strict: true` on the tool definition, using a model that supports it (`claude-haiku-5-5` is one). The setting is known as strict tool use. Code should look at the stop reason before relying on the value, because type safety is guaranteed when that reason is `tool_use`.